Before building a pipeline that grants a team's GitHub repositories to Claude in Slack, check whether your organization is allowed to add repositories to a Claude Tag Bundle at all. Some aren't. If yours stores data outside the US, it belongs to the group that can't, which Claude Tag calls organizations with restricted changes. Data location is one way into that group, which includes such organizations without being defined as only them. The Claude Tag API that the pipeline would use is a beta, and access to it requires Claude Enterprise.